A recruiting coordinator wants a dashboard showing upcoming interview bookings and who is attending each one. The developer building it on Zoom sees two similar view permissions and asks whether the admin one reaches more APIs.

In the classic scopes reference of the Zoom plugin's oauth skill (`anthropics/knowledge-work-plugins`), it does not. The classic OAuth scopes `scheduler:read` and `scheduler:read:admin`, both permissions that an app can request, share the description "View scheduler" and the same associated APIs: List schedules, Get schedules, List scheduled events, Get scheduled events, List availability, Get availability, Get scheduled event attendee, Get user, List team, get routing response and Report analytics.

For the dashboard, List scheduled events matches the bookings and Get scheduled event attendee matches the attendee details. Both APIs appear under each of the two scopes.